**A guest joins a channel that nobody has configured**

If a Slack guest is in a channel and neither the channel, its workspace nor the organization's Slack defaults says how to handle guests, the policy in force is `{"type": "restrict"}`. Once any level stores a guest policy object, the nearest one takes effect. In claude.ai the option reads "How should Claude work in channels with guests," and in the Claude Tag API (beta, Claude Enterprise only) it is `guest_policy`.